**Q: I committed our OpenTelemetry variables to the repo's `.claude/settings.json` so everyone on the project would export automatically. Nothing happens. Would `settings.local.json` work better?**

It wouldn't. Claude Code ignores the OpenTelemetry exporter variables in both of a repository's settings files, `.claude/settings.json` and `.claude/settings.local.json`. A repository therefore can't use them to turn telemetry on, choose where it goes or capture content. You have two working routes. An administrator can set the variables in managed settings, or each developer can set them in their shell or in `~/.claude/settings.json`. One exception remains: a repository can turn a signal off by setting its exporter selector to `none`, unless managed settings, a `--settings` file or the launch environment sets that variable.